**Sorting exercise: which MCP tunnel traffic crosses the forward proxy?**

A team has configured a forward proxy for its Claude Enterprise MCP tunnel and wants to know which of five connections will use it. One rule settles all five: the forward proxy carries only the tunnel stack's connections to Anthropic.

| Connection | Port | Uses the forward proxy |
| --- | --- | --- |
| `tunnel-client` (tunnel client) to `elm.relay.anthropic.com` and `maple.relay.anthropic.com` | 443 TCP | Yes |
| `setup` (setup component) to `api.anthropic.com` | 443 TCP | Yes |
| `mcp-proxy` (the stack's proxy) to your MCP servers | Set by your routes | No |
| Helm, cluster nodes, and Docker to `us-docker.pkg.dev` or your registry mirror, during an install or upgrade | 443 TCP | No |
| cosign to `us-docker.pkg.dev` and `tuf-repo-cdn.sigstore.dev`, verifying before an install or upgrade | 443 TCP | No |

Four rows share 443 TCP. The `mcp-proxy` row alone takes its port and protocol from route configuration.

For the two "Yes" rows, the network team allows the connections on the proxy. The first row needs more, whether or not the proxy intercepts TLS: the tunnel client's connections are long-lived and should have neither a time limit nor a size limit, because the calls running on a connection end when it is closed.

If the proxy inspects that first row's traffic, it is handling a WebSocket connection that all calls share. It then has to allow the upgrade over HTTP/1.1, carry binary messages of up to 128 KiB, and relay binary messages, pings, and pongs with no added delay.